**Q: I'm doing a security review of `docket-watcher`. My understanding is that just one component ever reads raw court filings, and that it can't write anything. Correct?**

That's correct. In the `docket-watcher` template from Anthropic's anthropics/claude-for-legal repository, `docket-reader` is the only one of the three isolation tiers that touches filings. Its tools are `Read` and `Grep` only, so it has no `Write` or `Edit`. Its connectors are trellis and courtlistener, both read-only.

What it hands onward is constrained too: `docket-reader` returns length-capped, schema-validated JSON. The restrictions exist because the template treats court filings as untrusted input. The filer controls the text and can embed prompts, URLs and instructions aimed at the agent, so the other two tiers, `deadline-mapper` / Orchestrator and `tracker-writer`, do not touch filings.